Before a Zoom webhook endpoint goes live, its handling of signatures, the values used to verify incoming Zoom webhook requests, should be validated by testing the endpoint. This pre-launch advice appears among four testing points, with the others covering ngrok, webhook logs and retry behavior. It is the item labeled "Test endpoint" in the webhooks subscriptions reference of the partner-built Zoom plugin for Claude, hosted in Anthropic's `knowledge-work-plugins` repository.